**One login for both the CLI and the app**

To let both the command-line tooling and the web app reach Anthropic with a single sign-in, run `ant auth login`; the two share that login. Developers who prefer a key can get one at platform.claude.com and uncomment the `ANTHROPIC_API_KEY` line in `.env` instead. Neither route is enough unless the organization behind it has Managed Agents access. These are the authentication options for the road trip planner, a Claude Managed Agents chat app in `anthropics/claude-quickstarts` under `managed-agents/roadtrip-planner`.